**The sandbox `credentials` block**

`credentials`, nested inside Claude Code's `sandbox` setting, closes a gap left by deny rules. Anthropic's AI-native SDLC playbook (August 21, 2026) notes that `permissions.deny` governs Claude's file tools, yet a sandboxed shell command could still read `~/.ssh` or `~/.aws/credentials` by default. The block denies those reads and strips the named secrets from the environment of every sandboxed command:

```json
"credentials": {
  "files": [
    { "path": "~/.ssh", "mode": "deny" },
    { "path": "~/.aws/credentials", "mode": "deny" }
  ],
  "envVars": [ { "name": "GITHUB_TOKEN", "mode": "deny" } ]
}
```